Eve Legal's finance team uses dashboards built with Claude to watch the cost of the company's workflows. According to Anthropic's case study on Eve, an AI-native platform for plaintiff-side law firms, the dashboards flag when the cost of a workflow creeps up week over week. The example given of such a workflow is writing a demand draft.